**Q: Once a peer comparison is finished and sent, does Anthropic's comps skill suggest any kind of retrospective?**

It does. Under the heading "Continuous Improvement," the comps-analysis skill in Anthropic's financial-services repository poses five questions to ask after a comparable company analysis is completed:

1. Did the statistics reveal unexpected insights?
2. Were there any data gaps that limited analysis?
3. Did stakeholders ask for metrics you didn't include?
4. How long did it take vs. how long should it take?
5. What would make this more useful next time?

These questions come after completion and are separate from the skill's output checklist, which is verified before the analysis is delivered.